Hemoglobin content is the percentage of a cell's counts that come from hemoglobin genes. The scverse quality control guidelines in the single-cell-rna-qc skill of Anthropic's bio-research plugin use it as an indicator of blood contamination in non-blood tissues, and call it particularly important for tissue samples such as brain and liver. Hemoglobin genes are those matching either of these patterns, which exclude Hbp1/HBP1:

```
^Hb[^(p)]
^HB[^(P)]
```